When many teams add skills and tools to one shared agent, they need a written agreement on two questions: who owns what, and which conditions must hold before something new ships. The single agent loop kit, published by Anthropic as anthropics/single-agent-loop-kit, supplies a template that answers both, at `skill/templates/CONTRIBUTING-skills.md`. A team copying it is expected to change the names and paths to match its repository. The kit is a reference implementation that is not maintained and does not accept contributions.